**An upload turned away on a quiet day**

Only a handful of requests have gone out this minute, yet a plugin upload is refused. In the Claude Enterprise Plugins API that can happen when the organization is over its content-scan rate or when the service momentarily lacks capacity for one more upload. The capacity case can also affect served-version changes and validations. These refusals use the same status as an exceeded rate limit, `429`, and need no special branch: pause for the seconds given in `retry-after`, then send the request again.